**Claude Approvals says my name is "no fact and no usable classifier"**

*I've written a few of these policies before, but this one has me stuck. I referenced `repo/change_risk` and Claude Approvals refused the policy file with "this names no fact and no usable classifier". Where do I look?*

Claude Approvals, the check that reports who still has to approve a GitHub pull request, couldn't match the name to a policy fact or to a classifier that it can use. In general, compare the name with the list of policy facts. For a `repo/<name>` reference like yours, confirm that `.claude/classifiers/<name>/def.yml` loads. In your case that is `.claude/classifiers/change_risk/def.yml`, and it has to sit beside the policy file or in a directory above it. Until the refusal is fixed, the whole policy file is unusable.